**600+ endpoints or one**

More than 600 endpoints, each with a fixed response, make up the Zoom REST API, so an integration that needs several resources sends several requests and often gets back fields it never uses. One endpoint does the work on the other side of the comparison: the caller names exact fields, gathers multiple resources in one request and no longer over-fetches. That second design is the beta Zoom GraphQL API, and the comparison is drawn in the GraphQL reference of the partner-built Zoom plugin in Anthropic's knowledge-work-plugins GitHub repository.